# Worked example: the files of `first-mod`, a Claude Code mod

`first-mod` is a small Claude Code mod, meaning a plugin with code that runs on events. It counts the tool calls Claude makes, shows the count beside the spinner, and adds a `/tally` command that prints it. Three files make it up.

The first, `first-mod/.claude-plugin/plugin.json`, is the manifest that a mod needs because it is a plugin. No special fields appear in this one:

```json
{
  "name": "first-mod",
  "version": "0.1.0",
  "description": "Counts Claude's tool calls, shows the count beside the spinner, and adds a /tally command",
  "author": { "name": "Your Name" }
}
```

The second, `first-mod/hooks/hooks.json`, is read by Claude Code when the plugin loads. Its `modules` key marks the plugin as a mod and holds one path to the code, relative to `hooks.json`:

```json
{
  "description": "The first-mod hooks module",
  "modules": ["./register.js"]
}
```

The third, `first-mod/hooks/register.js`, is the code, known as the hooks module. At load time Claude Code calls the exported `register` function with `on` as its argument. The four `on` calls below register four hooks, which are handlers for the events they name:

```javascript
let calls = 0

export function register(on) {
  on('session.start', async ($, e, next) => {
    await $.command.register({
      name: 'tally',
      description: 'Show how many tool calls Claude has made',
    })
    return next(e)
  })

  on('tool.call', async ($, e, next) => {
    calls += 1
    $.ui.invalidate('ui.render')
    return next(e)
  })

  on('command.run', { command: 'tally' }, async () => {
    return { text: 'Claude has made ' + calls + ' tool calls since this mod loaded' }
  })

  on('ui.render', { component: 'Spinner' }, async ($, e, next) => {
    return next({ ...e, props: { ...e.props, suffix: ' · tool calls: ' + calls + '…' } })
  })
}
```

In order, the hooks add the command, count and request a redraw, print the total, and extend the spinner's text.